For a new OAuth app in the Claude Console to charge Claude usage to customers' own organizations, two selections matter during creation. One is a checkbox that accepts the Linked Billing Beta Terms on the organization's behalf. The other sits under **What the app can do**: make sure **Bill and link to organizations** is selected. That option grants the permission that Linked billing (beta) depends on, the `billing:attribution` scope.